`page=page_xyz...` is the only addition in a follow-up request to `/v1/organizations/usage_report/messages`, the usage endpoint of the legacy Usage and Cost API for Claude Console organizations. Its value comes from the `next_page` field of the previous response. `starting_at`, `ending_at` and `limit=7` keep the values that the first request used. `$ANTHROPIC_ADMIN_KEY` holds the Admin API credential.

```bash
curl "https://api.anthropic.com/v1/organizations/usage_report/messages?starting_at=2025-01-01T00:00:00Z&ending_at=2025-01-31T00:00:00Z&limit=7&page=page_xyz..." \
  -H "anthropic-version: 2026-10-21" \
  -H "x-api-key: $ANTHROPIC_ADMIN_KEY"
```